**`terminationGracePeriodSeconds` and `stop_grace_period`**

`terminationGracePeriodSeconds` on Kubernetes and `stop_grace_period` on Docker Compose set the stop timeout for a Claude Code self-hosted runner: how long the supervisor waits after `SIGTERM` before killing it. Kubernetes defaults to 30 seconds, so without the setting it can stop the pod before the runner finishes shutting down. The deployment recipes for self-hosted environments, which are in public beta on Team and Enterprise plans, use 90 seconds.

```yaml
# Kubernetes, in the Pod spec
terminationGracePeriodSeconds: 90
```

```yaml
# Docker Compose, on the service
stop_grace_period: 90s
```